Some requests from a developer's laptop never appear in the logs of a ski resort's self-hosted Claude Managed Agents server. He builds lift-queue forecasting agents and is puzzled, since he activated the `cma-server` profile that `cma-server-admin login` wrote for the `ant` CLI.

A profile alone doesn't fix the destination. When `ANTHROPIC_BASE_URL` is unset, `ant` can send a request to `api.anthropic.com`, whether the profile was passed as a flag or activated. The request's contents travel with it, including any key, secret or other data. Two known paths lead there: `ant beta:worker` commands ignore `--profile`, and other commands stop using the active profile after `ant auth logout`.

The remedy is to set the variable to the URL used at login, in a terminal kept for this server:

```bash
export ANTHROPIC_BASE_URL=https://cma.example.com
```

Claude Code and `docker compose` read the same variable and must not run in that terminal.